**Will members notice if we retire the connector's OAuth setting?**

*Our tunneled MCP server in Claude Enterprise runs with Tunnel OAuth configuration on. We'd like the metadata documents to carry the URLs instead. I told the team it's a silent toggle flip. Was I right?*

No, warn them first. In split metadata, the two OAuth documents list one hostname for browsers and a tunnel hostname for Claude. To move a connector from **Tunnel OAuth configuration** to that method, an Owner removes the connector and adds it again with the setting off. Members have to connect again after that change.

Finish the edits to both documents before the Owner steps in: the authorization server's metadata and the MCP server's `/.well-known/oauth-protected-resource`. Check as well for clients on your own network, because they can't sign in after those edits.